Hitting your organization's cap on the cloud that you chose blocks further links there, and your account team or Anthropic support is who to ask for more. The same block can surface at **Next** when you're merely regranting access to a linked account; then tell Anthropic support that the account is already linked. In both situations, the Verification Portal for Claude Platform shows “Account limit reached”.